The quote-build skill of Claude for Manufacturing tells Claude to flag an extrapolation explicitly whenever a customer asks for a quantity far outside anything the plant has run. Its example is a price at 50,000 units derived from experience at 500. The skill calls such a figure "an extrapolation, not a quote" and says that stating this protects everyone.